# Recipe: a product assistant that searches only your blog and one partner site

**Goal.** Have Claude answer questions about recent announcements using two chosen sites, through the Claude Messages API and the Python SDK.

**Starting point.** A Messages API request gets web search from a tool entry in `tools`. The basic form is `{"type": "web_search_20250305", "name": "web_search", "max_uses": 5}`, in which `max_uses` holds the turn to five searches.

**Add the allowlist.**

```python
import anthropic

client = anthropic.Anthropic()

response = client.messages.create(
    model="claude-opus-5-6",
    max_tokens=4096,
    messages=[{"role": "user", "content": "Look up the latest product announcement."}],
    tools=[
        {
            "type": "web_search_20250305",
            "name": "web_search",
            "max_uses": 5,
            "allowed_domains": ["example.com/blog", "trusteddomain.org"],
        }
    ],
)
print(response)
```

`allowed_domains` limits results to the listed domains. Write each entry as a bare domain and leave off the scheme. A path after the domain is optional, so `example.com` and `example.com/blog` are both valid forms.

**Variation: exclude instead of include.** If the assistant should search broadly and avoid only certain sites, remove `allowed_domains` and supply `"blocked_domains": ["untrustedsource.com"]`. Results from blocked domains are never included. Choose one approach per request: the API returns a 400 error when both fields are present.

**Variation: Claude Managed Agents.** In that product web search is on by default in the agent toolset. Put `allowed_domains` or `blocked_domains` on the toolset's `web_search` entry. The same entry accepts `user_location`, the setting that localizes results to a user's location. Managed Agents offers web search without `max_uses`, so the five-search cap has no counterpart there.